**New to cosign here. Which MCP tunnel artifacts do I point it at, and what am I checking on each?**

A Claude Enterprise MCP tunnel release has three artifacts, each referenced by digest: the Helm chart, the proxy image, and the tunnel client image.

```
us-docker.pkg.dev/anthropic-public-registry/charts/tunnel@<chart-digest>
us-docker.pkg.dev/anthropic-public-registry/images/tunnel-gateway@<gateway-digest>
us-docker.pkg.dev/anthropic-public-registry/images/tunnel-client@<client-digest>
```

Every one of them gets two checks with cosign 3 or later. `cosign verify` checks the signature, and `cosign verify-attestation --type slsaprovenance1` checks the provenance. That makes six checks in total, and all of them must pass. Both commands also take the `--certificate-identity-regexp` and `--certificate-oidc-issuer` flags for Anthropic's release workflow. Fill in the digest placeholders from the MCP tunnel releases page, not from the registry.